**Q: Zoom Canvas on Claude: file-level tool names?**

The Zoom Canvas listing on the Claude marketplace includes these file tools:

```
canvas_create_file
canvas_delete_file
canvas_file_search
canvas_get_file_metadata
canvas_list_all_file_children
```

Going by their names, they cover creating a file, deleting one, searching for files, getting a file's metadata and listing all of a file's children. The same listing also includes a tool named `canvas_get_spec`. One naming detail matters if you are scanning the list: the search tool is `canvas_file_search`, with the verb last, while the other four file tools put the verb directly after the `canvas_` prefix.